**Q: Do subagents in Claude Code get exactly the same tools as my main conversation? One of mine seems to have fewer.**

Fewer is expected. A subagent starts from the built-in tools and MCP tools available in the main conversation, and Claude Code narrows that pool with two filters. The first removes a short list of tools from every subagent, including `AskUserQuestion` and `EnterPlanMode`. The second reduces the built-in tool set for subagents that run in the background. Background is the default, so a subagent passes through both filters unless it runs in the foreground.

Forks are the exception. A fork skips both filters and receives its parent conversation's exact tool pool.